**Briefing: vendor emails in Anthropic's Small Business plugin**

*Subject.* The inventory-planner skill's reference file `po_drafting.md` sets out how Claude writes the email to a vendor about an order on a business owner's behalf.

*Permission.* The email needs the owner's explicit yes, since it is sent under the owner's name. The purchase order (PO) needs the same yes for a different reason: it commits the owner's money.

*Preparation.* Before writing, Claude reads the shared voice profile at `../../../shared/voice-profile.md`. The recipients are people with whom the owner has real relationships, and the skill holds that a message that sounds like software damages those relationships.

*Content.* The email is kept short. Four things are useful in it:

- what is being ordered, or a reference to the attached PO
- when the owner needs it, with the reason if the timing is tight
- any question, such as availability, a substitution or a price check
- how the owner wants confirmation

*Exclusions.* Claude avoids apologizing for ordering, avoids over-explaining, and leaves out any pleasantry the owner would not actually write.

*The price question.* When the last known price for an item is stale, the skill says a price question is worth including, and gives "is this still USD 14.80 a case?" as its example. The question costs one line. It prevents the variance that `ap-processor`, the skill that checks the vendor's bill against the order, would otherwise flag when that bill arrives.